# Design note: how page comments are routed in Claude Tag

Claude Tag, Claude in Slack, can publish web pages hosted on claude.ai. Comments on those pages serve as a second route to Claude, alongside the Slack thread.

**Destination.** A comment sent to Claude is delivered to the Claude session behind the thread that published the page. A thread that has been idle for a while still receives it. The response can land on the page's comment thread, in Slack, or in both.

**Effect on the page.** Change requests do not create a new link. Claude edits the page and republishes at the existing address, which means anyone viewing it sees the update.

**Permissions.** There are two levels. Commenting is available to anyone able to open the page. Sending a comment on to Claude is available to anyone able to post in the source Slack channel.

**Scope.** The routing applies only to pages Claude published from a channel or from a thread within a channel. It does not cover pages Claude published in a direct message, nor artifacts that a user published from their own Claude Code session and linked in Slack. Changes to those are requested in the conversation that produced them.

**Switching it off.** Telling Claude in the Slack thread to stop watching a page ends the flow of that page's comments to Claude.

**Fallback.** The Slack thread works regardless of whether the page is being watched. Someone whose comment got no answer should ask there, and Claude can resume work on the page from the link it posted.